An approved connector and one limited to its test page can look identical in the Claude Console: both read **Test link only** until Anthropic turns on the **Continue with Claude** dialog box (beta). Seeing that label after a review is no reason to submit again; ask Anthropic support about approval. The other possible values are **In review**, **Live** and **Not approved**. Since the decision isn't sent by email, follow these statuses in the connector row's **Sign-up with Claude** column.